**No audit entry after my API delete. Did it fail?**

*I removed a Claude Tag session through the Compliance API, then searched our audit log and found nothing. Should I assume the session is still there?*

A missing entry doesn't tell you that. When you delete a session through the Compliance API, the action can show up in your organization's audit log as a `ccr_session_deleted` activity, but the session may have been deleted even when you find no such activity. Go by the response to the delete request: `200` confirms the deletion, while `404`, `409`, and `503` don't. The delete endpoint is in beta, for organizations on the Enterprise plan with the Compliance API enabled.